A folder called ./math-proof-run, beneath the current directory, is where a siege run lives when no other location is chosen. A user who wants a different place names it at the start of the command with the DIR setting, and the run then uses that directory's absolute path throughout. This default and its override belong to the `/math-proof:siege` skill of the math-proof plugin for Claude Code.